**An eval that any agent loop can drive**

Any agent loop can run the auto-claims eval from the Claude Cookbooks latency cookbook, because the code depends on nothing beyond the standard library and never calls an API itself. It supplies tasks, a system prompt, simulated tools and graders. Data comes from two files in `data/final/`, `items.json` and `ledgers.json`, while the manual's text, the parts catalogue and each task type's grader live in `_gen/`. A reader looking for the generators or solvers will not find them, since they don't ship. The package is `desk_agent` in anthropics/claude-cookbooks.